**Q: Our device differs a bit from its predicate. I figured the protocol from Anthropic's skill would stick to the similarities and leave the differences out. Right?**

No, the differences must be listed, along with a justification that they do not affect safety or effectiveness. This applies to devices on the 510(k) pathway in the clinical-trial-protocol skill of Anthropic's healthcare plugin.

The protocol first identifies the predicate, which is the device used for comparison. It gives the predicate's name, manufacturer, 510(k) number (K-number) and indications for use. It then argues substantial equivalence on three grounds:

- Similar intended use, with an explanation of how
- Similar technological characteristics (materials, design, energy source)
- Similar performance data

The differences and their justification follow that argument.